A graduate student writing about climate startups wants one example of a small company using an AI model in physical carbon removal work, not just office software. She needs to know where it operates and which product it uses.

Charm Industrial fits. It is a carbon removal company based in North America, and Anthropic's customer case study on it gives its company size as small. The product it uses is the Claude Platform. In the case study's industry field, Charm Industrial appears under the category "Beneficial Deployments." For her citation, the student can record four details from Anthropic's page: industry "Beneficial Deployments," company size small, product Claude Platform, location North America. The study is titled "Charm Industrial accelerates carbon removal operations with Claude."